**Which memory locations are well formed on Amazon Bedrock**

A leading `/`, at least 1 and at most 20 segments, no empty segment, and no segment equal to `.` or `..`: these rules shape the location of a memory, the text document kept inside a memory store. So `/projects/foo/notes.md` is well formed, while `notes.md`, `/projects//notes.md` and `/projects/../notes.md` each break one rule. Uppercase and lowercase letters count as different. The field that must meet these rules is the `path` body parameter of Create a Memory, a beta Claude API endpoint on Amazon Bedrock.